**`parse`, `Thread<T>` and `outputConfig(MyClass.class)`**

These are the routes to a parsed structured output result on the Claude SDK's message thread helper (beta header `message-threads-2026-08-12`) in four languages. Python and TypeScript call a method on the thread. C# and Java make the choice while creating the helper.

```
thread.parse(...)                              # Python, TypeScript
client.Beta.Messages.Thread<T>(...)            # C#
thread(...) with outputConfig(MyClass.class)   # Java
```

In each case, the output format is given at helper creation and stays the same, since a later turn can't change it.